**Design note: how a Claude Opus 5.5 financial analysis is organized**

*Reading comes first.* Claude Opus 5.5 synthesizes across the user's full set of financial documents before building anything. Tax brackets, withdrawal sequences and Social Security timing, which most calculators handle separately, are treated as connected, and Opus 5.5 reasons through how they cascade over decades. In one sample retirement plan, that first pass found that a 2031 mortgage payoff, the peak earnings window and a Roth conversion opportunity all overlapped.

*Large plans are split up.* A plan may involve many accounts, tax considerations and interdependent variables. For these, Claude spins up sub-agents, helpers that model different scenarios in parallel, and synthesizes what they return. This is how it handles longer-running analysis without hitting context limits.

*The output is adjustable.* Opus 5.5 delivers a working financial model with probability distributions across the scenarios it modeled, an interactive scenario explorer and a clear action plan. The explorer hands control to the user. Each strategy, such as delaying Social Security to 70 or holding a two-year cash buffer, can be switched on or off while the probability distribution shifts in response. Assumptions about returns, inflation and spending can be changed as well.

*The scope is bounded.* The model is built from the inputs provided and from general financial principles. A licensed advisor would account for the person's full financial picture, tax situation and personal circumstances in a way that this analysis does not. Strategies should go to a fee-only financial planner or CPA for review before the plan is changed.